**Q: I assumed that indexing by summary means sending every contract in full to Claude first. Won't that be a lot of tokens before anyone even asks a question?**

It doesn't have to be. In the Summary Indexed Documents example from the Claude Cookbook's summarization guide, where a short summary of each document is ranked against a query, the index summary comes from only the beginning of the text. The Python prompt inserts a slice:

```python
prompt = f"""
Sublease agreement text:
{content[:2000]}...
Summary:
"""
```

That excerpt omits the prompt's instructions. Since `content` is a string, `content[:2000]` keeps the first 2,000 characters. The reasoning is that the initial ranking does not need much information. The full text is sent to `claude-sonnet-5-5` later, only for the document chosen for clause extraction.